**SDK header files as the authority for Zoom Linux method signatures**

The SDK header files are the authoritative reference for method names and signatures in the Zoom Meeting SDK for Linux, according to the Zoom plugin's Linux guide. The guide warns that reference samples may have outdated method names. Its advice for signature mismatches is to always verify a method against the actual header files rather than trusting a sample.